**Q: Setting up custom roles in Claude Enterprise. What order do I do things in?**

The typical workflow has three steps:

1. Create the custom roles, each one a set of permissions for the features members may use.
2. Assign those roles to groups.
3. Set the members' roles to "Custom."

After the third step, each member's access is governed entirely by the custom roles assigned to the groups they belong to. That last step is required, because a member left on the User, Admin, or Owner role keeps taking permissions from that role and isn't affected by custom roles. Custom roles are an Enterprise plan feature and are managed at Organization settings > Roles.